A continuous-improvement lead has to tell her director what will happen, step by step, once they ask Claude to link up an unsupported plant system.

The quick start of the `custom-connector` skill in the Claude for Manufacturing plugin gives the sequence:

1. Identify the system precisely: vendor, product, version, on-prem or cloud.
2. Scope the need to one data flow.
3. Work the ladder, the skill's seven ranked access methods, in order.
4. Report the finding and its tier before building anything.
5. Pick the tier, and record why and what was ruled out.
6. Handle credentials narrowly; they never enter the conversation.
7. Build only what was scoped, then map it onto the consolidated schema.
8. Test against real data, show it back, and ask what's still missing.
9. Say how it will break.

The director therefore sees a finding before anything gets built.